**`plugin_id_hash` on `claude_code.plugin_loaded`**

`plugin_id_hash` is a deterministic hash computed from a plugin's name and its marketplace. Claude Code attaches it to `claude_code.plugin_loaded`, the OpenTelemetry event logged once per enabled plugin at session start, and sends it only to the exporter you configured. Since the same name and marketplace produce the same hash, an administrator can count the distinct third-party plugins loaded across a fleet without recording what those plugins are called.